**Reviewing a pull request whose code you don't trust**

You don't need an untrusted pull request's branch locally to get a deep review of it. Claude Code's ultrareview (research preview) clones `github.com` pull requests in the cloud. Stay on a branch you trust, because trusting a folder allows git and Claude Code to run programs named in its git configuration and project settings. From there, pass the PR number to the subcommand and finish with the trust flag, available from Claude Code v2.1.309:

```bash
claude ultrareview <PR number> --trust-workspace
```